`ce-plugins-2026-09-01` was the beta header for the Plugins API, which Claude Enterprise organizations use to inventory their plugins, publish new versions from their own pipelines, and control who can use each plugin. On December 14, 2026, the API left beta and stopped requiring this header. One condition applies to dropping it: a request sent without the beta header must include a valid `anthropic-version` header.